Noor, a hobbyist game maker, remembers giving a heart to a clever puzzle artifact in Claude some weeks ago and can't find it again. She also wants a record of which of her own creations she put forward publicly. A Claude data export covers both. She runs it from Settings > Privacy > "Export data" on the Claude web app or Claude Desktop.

The export includes her Claude profile, a list of the artifacts she added or asked to add to her profile or to Explore, and her hearts. Each heart shows when she gave it, which helps her narrow down the puzzle by date. The artifact's link appears beside the heart only if that artifact is still public.